Build and Scale were plans for the Claude API that Anthropic deprecated on October 8, 2024. A standard feature suite took their place, and that suite was the one formerly referred to as Build. Additional features beyond the standard suite were made available through sales. After the change, then, the offering consisted of the standard suite plus those sales-provided additions.